Two consultants are choosing a starting point for clients. One client runs four kinds of agents on a single host, with limits set by a security officer. The other spreads sandboxes across several servers.

The `openshell-policy` quickstart in anthropics/claude-quickstarts suits only the first. Its README says to use it if you run several kinds of Claude Managed Agents on sandboxes you host, a different person decides their limits than operates them, and you need to show afterwards that the limits held. It says to look elsewhere in three cases. If one static `policy.yaml` covers the agents, the simpler `../openshell` quickstart provides that. Running NVIDIA OpenShell sandboxes on more than one host, as the second client does, is another. The third is when the agents' risk is in MCP servers or web tools, which never pass through a sandbox.